**Q: Does `/claude-api build-eval` take arguments?**

Yes. `/claude-api build-eval` is the `claude-api` skill's command for building an eval (inputs, a runner and a grader) for a Claude-powered app, and it opens with an interview. Whatever you pass as an argument is treated as your answer to the first question: what you want to measure. For example:

```
/claude-api build-eval the ticket summarizer
```

Claude then confirms that target with you instead of asking from scratch. Without an argument, it starts by asking which use case or feature you want to evaluate. Name a single flow, because each eval covers one.